**Q: I'm wiring up polls for Zoom meetings. What's the full set of calls for making, reading, editing and removing them, and can several be created at once?**

Several can be created at once with `POST /meetings/{meetingId}/batch_polls`. The Zoom Meetings API reference in the Zoom plugin for Claude (anthropics/knowledge-work-plugins) lists these calls under the Polls tag, with their operation IDs from Zoom's OpenAPI document:

```
POST   /meetings/{meetingId}/batch_polls      createBatchPolls
GET    /meetings/{meetingId}/polls            meetingPolls
POST   /meetings/{meetingId}/polls            meetingPollCreate
GET    /meetings/{meetingId}/polls/{pollId}   meetingPollGet
PUT    /meetings/{meetingId}/polls/{pollId}   meetingPollUpdate
DELETE /meetings/{meetingId}/polls/{pollId}   meetingPollDelete
```

On `/polls`, `GET` lists a meeting's polls and `POST` creates one. Once a `{pollId}` is added, `GET` fetches that poll, `PUT` updates it and `DELETE` deletes it. Poll updates use `PUT`, whereas updating the meeting itself (`meetingUpdate`) uses `PATCH`.